**Event names for audio, sharing, chat, recording and captions in the Zoom Video SDK for Web?**

All of them are passed to `client.on()` along with a payload callback. Audio has three: `current-audio-change`, `active-speaker` and `host-ask-unmute-audio`. Screen sharing also has three: `active-share-change`, `peer-share-state-change` and `passively-stop-share`. Chat messages arrive on `chat-on-message`, recording uses `recording-change`, and transcription uses `caption-message`. For example:

```javascript
client.on('active-speaker', (payload) => { ... });
client.on('chat-on-message', (payload) => { ... });
client.on('caption-message', (payload) => { ... });
```